The example text for the Conflict of Interest Policy in FDA-Clinical-Protocol-Template.md, from Anthropic's anthropics/healthcare repository, is a customizable guide. It opens: "The independence of this study from any actual or perceived influence, such as by the pharmaceutical industry, is critical." Actual conflicts held by persons with a role in the design, conduct, analysis, publication or any aspect of the trial will be disclosed and managed. Perceived conflicts will be managed in a way appropriate to the person's participation in the trial's design and conduct.